Staff at a nonprofit will walk through a long set of grant guidelines one part at a time. Their Python developer wants the opening call to make later calls cheaper and also to make any lost savings explainable. Two arguments do this on the Claude API. `cache_control={"type": "ephemeral"}` enables prompt caching. `diagnostics` opts in to cache diagnostics, which compares each request with the previous one.

```python
import anthropic

client = anthropic.Anthropic()
SYSTEM = "You are an AI assistant analyzing a large document. <document>...</document>"

r1 = client.beta.messages.create(
    model="claude-opus-5-6",
    max_tokens=1024,
    cache_control={"type": "ephemeral"},
    system=SYSTEM,
    messages=[{"role": "user", "content": "Summarize section 1."}],
    diagnostics={"previous_message_id": None},
)
```

`None` signals that there is no prior message to compare against, while the API still stores a fingerprint under `r1.id` for the next turn to reference. Cache diagnostics is stable, including on Claude Models on Google Cloud (Anthropic managed), although the Python SDK call uses the beta namespace.